A teaching assistant is preparing laptops for a programming course. Students will try out each other's skills, home-made slash commands and plugins in Claude Code, and he doesn't want shell commands written inline in those add-ons to run during the exercises.

One setting covers it. Claude Code 2.1.91 added `disableSkillShellExecution`, which disables inline shell execution in three places:

- skills
- custom slash commands
- plugin commands

Since a single setting reaches all three kinds of add-on, he doesn't have to treat them separately. He turns on `disableSkillShellExecution` on course laptops running 2.1.91 or later, and tells the students that any skill, custom slash command or plugin command they write should not depend on inline shell execution.